**So once tenant restrictions are on, our laptops are locked to our Claude for Government tenant wherever they go, right? Even off our network?**

No. The restriction follows the traffic path, not the laptop. Your network appliance is what adds the `Anthropic-Allowed-Tenant-Ids` header, the allowlist of tenants that Claude for Government enforces. A request that never passes through the appliance, such as one from a device off your network, has no header and isn't restricted. To close that gap, combine tenant restrictions with the controls you already use to make managed devices route through the appliance.